**Code review: a cleanup script that archives workspaces (Python SDK, Admin API)**

The pull request archives every active Claude Platform workspace that isn't on a keep list. It authenticates with an Admin API key read from `ANTHROPIC_API_KEY`.

```python
import anthropic

client = anthropic.Anthropic()
keep = {"Production"}

workspaces = client.organization.workspaces.list(limit=10, include_archived=False)
for workspace in workspaces:
    if workspace.name not in keep:
        client.organization.workspaces.archive(workspace.id)
```

**Blocking: Claude Code is missing from the keep list.** Anthropic creates the Claude Code workspace automatically at the first member's sign-in. Once it is archived, members of the organization can no longer sign in to Claude Code through Console billing.

**Blocking: there is no confirmation step.** An archive is permanent. Every Developer API key created for the workspace is archived within seconds, and keys scoped to the organization lose the ability to act in it. The SDK fetches further pages automatically, so `limit=10` sets the page size and doesn't cap the run at ten workspaces. Please print the candidates and archive only the IDs that someone has approved.

**Question answered: do we lose reporting?** We don't. Archiving deactivates the workspace and retains its historical data for reporting, and the Admin API continues to list the workspace's keys, marked as archived.

**Note: the default workspace.** It can't be archived, deleted or renamed, and List Workspaces returns it only with `include_default=true`.

**Suggestion.** If the goal is a tidier list, a workspace's name or color can be edited in the Claude Console: select the workspace, open **More actions** (three dots), choose **Edit details** and save. A one-off archive is available from the **More actions** menu as **Archive workspace**.